**Q: I've used the commercial-legal plugin for a while. Can amendment-history also check the amended contract against our playbook, or write the next amendment?**

Neither task is part of it. The amendment-history skill in Anthropic's claude-for-legal repository describes itself as "purely historical". It does not draft new amendments. It also does not compare the contract against the playbook kept in `~/.claude/plugins/config/claude-for-legal/commercial-legal/CLAUDE.md`, because that comparison is the job of the vendor-agreement-review skill. After producing its output, amendment-history offers a follow-up that routes there: "Want a full playbook review of the current agreement as amended?" Its own work is summarizing changes across a base agreement and its amendments, or tracing one provision through them.